Between patients, a dentist who owns her practice has about a minute to learn how the business is doing and which area deserves a closer look.

The output template of the business-pulse skill in Anthropic's Small Business plugin serves that kind of quick read in two ways. Its TL;DR section, the short summary near the top of the Business Pulse report, lists the three most important number-backed facts in order of importance. The template's example for the first is "Cash balance USD 84k, down USD 6k WoW — two large vendor payments cleared," where WoW means week over week.

Below that, three sections carry their own green, yellow or red status (🟢, 🟡 or 🔴) in the heading: Cash & Finance, Revenue & Sales and Pipeline. She can read the three bullets, scan the three headings and open whichever one is not green.